An automation consultant building a form-filling agent cares most about whether simulated mouse clicks land dependably. Before borrowing ideas from Anthropic's example, he asks how its clicking code was worked out. The browser-use-demo in the anthropics/claude-quickstarts repository answers this in its changelog of Playwright-derived files.

The click emulation methods, meaning the code that produces mouse clicks in the browser, are in `browser_use_demo/tools/browser.py`. The entry dated 9/23/25 says they were "developed with reference to Playwright source code during debugging to ensure reliable mouse interactions." It lists the original source as Microsoft Playwright's click emulation implementation. That origin is why `tools/browser.py` appears in the changelog, which tracks files derived from or inspired by Playwright, and it tells the consultant that Playwright's own click code is the natural thing to read alongside the demo's.